Your account team needs the subscription ID from you in one Azure linking outcome. The Verification Portal for Claude Platform has confirmed access to the subscription, so nothing in the Azure setup should change, yet no link was made. Contact the team and pass along that ID when the message reads “This subscription couldn’t be linked”.